The `anthropic::platforms::bedrock` module of the Anthropic Rust SDK provides `ClientBuilder`, which creates a Claude client for Amazon Bedrock's `bedrock-runtime` endpoint. Its `from_env()` constructor relies on the default AWS credential providers, for example `~/.aws/credentials` or the `AWS_ACCESS_KEY_ID` and `AWS_SECRET_ACCESS_KEY` variables. `.region()` picks the AWS region, and `.build()?` finishes the client.

```rust
use anthropic::platforms::bedrock;

let client = bedrock::ClientBuilder::from_env()
    .region("us-west-2")
    // Required for models numbered 4.6 or lower
    .default_header("anthropic-version", "bedrock-2023-05-31")
    .build()?;
```

The `default_header` line is mandatory when the client calls a Claude model numbered 4.6 or lower, such as `global.anthropic.claude-opus-4-6-v1` (Claude Opus 4.6).